The Orshot connector gives Claude several ways to manage and distribute templates. Claude can organize templates in folders, share them with the user's team and switch between client workspaces. It can also mint signed dynamic URLs, which Orshot's listing in the Claude marketplace describes as being for OG (Open Graph) images and for embeds.